A platform engineer at a fitness-class startup maintains the service that handles live video sessions and their recordings. An upgrade is scheduled, and he wants to know what the service covers and what to re-examine afterwards.

In the partner-built Zoom plugin (anthropics/knowledge-work-plugins), the rivet-sdk skill lays out the Video SDK workflow, built on the Rivet module `VideoSdkClient`, in three steps:

1. Create, list and manage sessions.
2. Manage recording, BYOS (bring your own storage) and report endpoints.
3. React to session and recording webhooks.

One listed risk applies directly to his upgrade: ignoring recording and BYOS endpoint field changes after upgrades. Because those fields can change, he should review the ones that his code sends to and reads from the recording and BYOS endpoints once the upgrade is in place.